A recruiter starting her own company has exported hundreds of contacts and plans to message all of them for interviews.

Anthropic's Founder's Playbook advises a narrower start. It says what a founder learns from potential users depends on two things: the quality of the questions and whether they reach the right people. It calls a precise target profile "infinitely more valuable than a long contact list."

The profile should state the job titles, company types, team structures, and seniority levels most likely to feel the problem acutely. From there she identifies where those people can be reached: the communities, events, LinkedIn groups, and Slack workspaces where they congregate. Last, she builds a framework for whom to contact first, based on how close each person is to the problem. The guide says Claude is particularly helpful for deciding who to talk to.